# How to test a Claude Desktop SSH connection from a terminal

Running `ssh` yourself shows whether a connection that fails in Claude Desktop also fails outside it. Use a terminal on your own computer. Windows users should open PowerShell, since Desktop doesn't use the `ssh` that comes with Git Bash or WSL.

**1. Look for a ready-made command.** Select **View details** in the error. If an `ssh` command appears there, run it and go to step 4.

**2. Open the connection's settings.** Open the environment selector, hover over the connection under **SSH** or **Other machines**, and click the gear icon. Select **Edit connection…** if that item appears.

**3. Build the command.** Start with `ssh -v`. Add `-i` with the **SSH key (optional)** value, add `-p` with the **SSH port** value, and finish with the **SSH host** value:

```bash
ssh -v -i ~/.ssh/id_ed25519 -p 2222 devbox
```

An empty key field means no `-i`, and an empty port field means no `-p`.

**4. Act on the result.**

- If `ssh` connects, check whether yours is one of the SSH setups that work in a terminal but not in Claude Desktop.
- If `ssh` asks or warns about the host key, which is the key that the machine presents, check that key before you answer.
- If PowerShell can't find `ssh`, install Microsoft's OpenSSH client.
- If `ssh` fails as well, send its output to the remote machine's administrator or to your network administrator.